Migrating Admin API code to version `2026-10-21` invites over-correction: a developer learns that two response fields were removed and renames every occurrence of those names, requests included. Only the code that reads responses should change, to `group.type` for rate limits and `scope` for API keys. The inputs sent to Anthropic's API stay exactly as they were. In the Python SDK, a call such as the following keeps its argument names:

```python
client.beta.organization.rate_limits.list(model=..., group_type=...)
```

The two unchanged inputs are the `group_type` query parameter and the API key list's `workspace_id` filter.